**Q: I'm in the middle of a long task and got this. Can I keep going without updating right now?**

```text
API Error: 400 Claude Code 2.1.219 does not support this model; version 2.1.255 or newer is required.
```

Yes. This is the per-model wording of the `claude_code_version_too_old` error, meaning the model you selected needs a newer Claude Code. Switching to another model lets you continue in the current session:

- In the Claude Code CLI, run `/model`.
- In the TypeScript Agent SDK, call `setModel()` on the `Query` object in streaming input mode.
- In the Python Agent SDK, call `set_model()` on `ClaudeSDKClient`.

The workaround applies only to this wording. If the message says a version is required for your organization, update before continuing.